How a paused server tool turn is continued on the Claude API depends on whether one beta feature is enabled for the request. With it on, a response that stopped with `pause_turn` is resumed using that response's resumption token. Leaving the token out of a continuation that enables the feature can lead to a 400 error. The beta feature is Resumable Messages.